**Q: Bash + jq status line in Claude Code. How do I skip the 5-hour usage segment when there's no data?**

Add `// empty` to the jq filter. If `rate_limits` is absent from the session JSON, jq outputs nothing, the variable stays empty, and a `-n` test decides whether to build the segment:

```bash
input=$(cat)
FIVE_H=$(echo "$input" | jq -r '.rate_limits.five_hour.used_percentage // empty')

LIMITS=""
[ -n "$FIVE_H" ] && LIMITS="5h: $(printf '%.0f' "$FIVE_H")%"
```

`five_hour` is the rolling five-hour claude.ai subscription window, and `printf '%.0f'` formats its percentage without decimals. The guard is needed because Claude Code sends `rate_limits` only for Pro, Max, and Ultra subscribers or behind a Claude apps gateway with spend limits, and only after the first API response.